The Claude Code error `Artifacts need a claude.ai login` reports that an artifact publish or read was refused because the session lacks a usable claude.ai login. When the message says the credential is injected by the session's host environment, you can't change that credential in the current session. Start a session that is signed in to claude.ai instead.